**Nested requests in sign-up from a connector**

Sign-up from a connector, a beta flow of signing in with Claude, takes two separate requests, with the second inside the first.

- Claude's request is sent to the developer's authorization server. It asks for access to the person's account with the developer.
- The developer's sign-in request is sent to `auth.claude.com`. It asks who the person is.

Sender, destination and question all differ between the two.